Who refreshes the token when a Claude Messages API call reaches an OAuth-protected Model Context Protocol (MCP) server? The developer does: getting the access token and refreshing it are handled by your own code. The token then travels in the server definition, which is sent on every request along with a toolset that names the same server.

```json
{
  "mcp_servers": [
    {
      "type": "url",
      "url": "https://mcp.example.com/sse",
      "name": "tracker",
      "authorization_token": "YOUR_TOKEN"
    }
  ],
  "tools": [
    {"type": "mcp_toolset", "mcp_server_name": "tracker"}
  ]
}
```

In the beta MCP connector, these pieces are `authorization_token`, `mcp_servers` and the `mcp_toolset` entry in `tools`.